Your application has a duty of its own for any tool that it executes for a Claude Managed Agents (beta) agent: check the call's outcome before running it. Tools that your application runs itself are called custom tools. They are not outside the permission system. The same permission policies that control calls across the agent toolset and MCP toolsets also control which custom tool calls can run, and the check matters because the execution step happens in your code.